Because the sample server in the MCP tunnels quickstart accepts calls without authentication, a tester has nothing to authenticate after adding it to an agent in the Claude Console. MCP tunnels are a Claude Platform research preview for reaching private MCP servers. The server's card might still display something that looks like an unfinished step, worded either **Needs vault** or **Connect**. For this sample server, both are safe to ignore.